Collectors of vintage synthesizers upload manuals to a question-answering site that should cite a page with every answer. Half the library consists of PDFs exported from publishing software. The other half is photographed paper saved as PDF, where no words can be selected.

With the citations feature of the Claude API, a PDF `document` block that sets `"citations": {"enabled": true}` has its text extracted and chunked into sentences. Citations to it have the type `page_location` and give page numbers, with the first page numbered 1.

That process depends on extractable text. Claude can't cite images, so a PDF that is a scan with no extractable text can't be cited. The exported manuals can yield page references and the photographed ones can't, so the site should promise page links only for files that contain real text.